**Finance asked whether the location of our Enterprise Frontier Safeguards bucket on Google Cloud changes what we pay. Does it?**

It can. Anthropic reads and writes a customer-owned storage bucket in Google Cloud Storage from `us-east5`, which is why it recommends that region. Placing the bucket elsewhere can affect your network transfer costs. Other regions are still allowed in this beta, provided they appear in the **Google Cloud region** list of the Claude Console's **Connect storage** dialog.

The choice has a narrow effect: it determines where your cloud provider stores the bucket's objects. Where model inference runs, and where Anthropic processes your data, don't change with it.